For looking up one credential of a Claude Tag Bundle instead of listing them all, the request is a GET to `/v1/organizations/claude_tag/bundles/{bundle_id}/credentials/{credential_id}`. No secret comes back, so the call cannot be used to recover one. Anthropic's beta organization API calls this operation Get Bundle Credential.